Growers are about to start using a greenhouse agent that reads sensor data from a protected MCP server. So far the developer's only test has been reading the chat replies.

Workload authorization grants (beta) in self-hosted Claude Managed Agents let the server fetch an OAuth token per agent, and their ordered test sequence opens with two checks based on session events.

First, the developer starts a session with only the vault that holds the `wag` credential, asks for an MCP tool, and confirms the tool call if it waits. The events must contain an `agent.mcp_tool_result` event with the tool's answer.

Second, the developer repeats this with no vault at all. A `session.error` event must show `no credential is stored` for that MCP server's entry. Refusal tests follow these two, and agents should not rely on the grant until the whole sequence passes.